**`OpenTelemetryRequest.ConversationId` (Anthropic C# SDK)**

`ConversationId`, set inside the `OpenTelemetryRequest` option, gives the calls of one conversation an OpenTelemetry conversation ID in the Anthropic C# SDK. It is applied by deriving a client with `WithOptions` and then sending the conversation's Claude API calls through the derived client. Below, `client` is an existing `AnthropicClient` and `parameters` holds the message request.

```csharp
var conversation = client.WithOptions(options => options with
{
    OpenTelemetryRequest = new() { ConversationId = "conv_42" },
});
var message = await conversation.Messages.Create(parameters);
```